**Q: Should I hardcode a number for `.version(...)` when I start a Claude Managed Agents session in Java? Not sure where the value comes from.**

Read it from the agent. The object returned by `client.beta().agents().create(...)` exposes both `id()` and `version()`, and those two values fill the typed agent reference, `BetaManagedAgentsAgentParams`:

```java
var session = client.beta().sessions().create(SessionCreateParams.builder()
    .agent(BetaManagedAgentsAgentParams.builder()
        .id(agent.id())
        .version(agent.version())
        .build())
    .environmentId(environment.id())
    .asyncTools(BetaManagedAgentsSessionAsyncToolsEnabledParams.builder().build())
    .title("Quickstart session")
    .build());
```

With that reference, the session names one specific version of the agent. The distinction matters because an update that changes an agent creates a new version, and each version is immutable. The class is imported from `com.anthropic.models.beta.sessions`.